An in-house programmer at a car dealership maintains a WinForms app for video walkthroughs with customers. He has a picture box ready and needs to put each incoming frame into it safely, knowing that native callbacks occur on background threads.

For WinForms, the Video SDK Windows guide in the partner-built Zoom plugin (Anthropic's knowledge-work-plugins repository) shows a handler for the C++/CLI wrapper's `VideoFrameReceived` event. It first checks `InvokeRequired`. When that is true, it passes the assignment to `BeginInvoke`; otherwise it sets the image directly:

```csharp
wrapper.VideoFrameReceived += (sender, e) => {
    if (InvokeRequired) {
        BeginInvoke(new Action(() => pictureBox.Image = e.Frame));
    } else {
        pictureBox.Image = e.Frame;
    }
};
```

The check belongs in his form because the wrapper fires the event from the native thread and leaves marshaling to the UI thread to the consumer.